To watch a 2026-07-28 cancellation take effect on the server side, you need a long-running tool and a server that reports its progress at the moment it stops. The MCP Inspector repository ships this as `slow_task`. Run that tool from the Inspector and press **Cancel** a few seconds in, and the terminal of the server shows how far the work had advanced. The tool comes from the composable test server config `cancellation-modern-http.json`, launched from the repository root once the test servers are built:

```bash
node test-servers/build/server-composable.js --config test-servers/configs/cancellation-modern-http.json
```